**When an Enterprise member lacks cloud sessions**

A member of a Claude Enterprise organization may have no remote Cowork sessions even after an owner enabled them in **Organization settings > Cowork**. If that member's role is **Custom**, access depends on their custom roles, at least one of which must include the Cowork in the cloud capability. Users, Admins, Owners, and Primary Owners need nothing extra, since turning on **Cowork in the cloud** reaches all of them. This holds where **Chat** and **Cowork** appear as separate options.